**Q: My helper script for Claude Desktop on 3P prints "Fetching token..." and then the token. Is that a problem?**

It is. The credential helper script that `inferenceCredentialHelper` points to in Claude Desktop on 3P (third-party mode) has a strict output contract. It must exit with code `0`, and its standard output must contain exactly one of two things, with no banners, prompts or log lines mixed in. The first option is the token by itself. The second is a JSON object, used when you also want headers sent with each request:

```json
{"token": "...", "headers": {"Name": "Value"}}
```

Remove the "Fetching token..." line from standard output so that only the token or this JSON remains.